**Q: We've been using the security review slash command in Claude Code for a while. Is its behavior fixed, or can we adapt it? Where would the options be?**

It is not fixed. The `/security-review` command, which runs an on-demand security analysis from a Claude Code session, can be customized for your specific needs. Its configuration options are documented in the GitHub repository `anthropics/claude-code-security-review`, at https://github.com/anthropics/claude-code-security-review, under the part of the README about the security review slash command. The same repository also holds the installation guide for the GitHub action that reviews pull requests, so look for the slash command part when the command is what you want to change.